One extra database in a self-hosted Claude Managed Agents deployment can go as soon as you finish with it, while another calls for a deliberate decision. The disposable one is the copy that you create to check whether a backup loads, and its name ends in `_restored`. The one to hold on to contains client writes from the period between a backup and its restore, and its name ends in `_upgraded`. Dropping that second database can't be reversed, so first confirm that nobody needs those records.